Students at a law school clinic turn over every semester, and the effect of that turnover on access is one item the clinic's data-handling rules should address. The others are what may be pasted into a session, the storage location of outputs, who can reach them, and the length of local retention. Together these make up the documented rules for privileged and confidential material that students are expected to follow. Documenting them is one of four ethical preconditions in `cold-start-interview`, the setup skill of the `legal-clinic` plugin in Anthropic's anthropics/claude-for-legal repository.